"cannot push to that repository" and "needs write access" are phrases from messages that the **Claude Ship** page can show while you set up PR Steward, the Claude Code feature that watches GitHub pull requests. The first describes your GitHub account, and the second describes adding the repository. For either one, connect an account that can push, or ask an Owner or Claude Ship admin who can push to do it.